**claude.ai rejects my key with no explanation. Where do I look?**

*All I get on claude.ai is this line, with no detail. Our key is in Azure Key Vault.*

```text
The encryption key couldn’t be added.
```

That message means the check on your customer-managed encryption key (CMEK) failed. **Add** on claude.ai runs the same check as **Verify** in the Claude Console and the Admin API's validate call, so look through the verification failure causes for your provider: AWS KMS, Google Cloud KMS, or Azure Key Vault.

For Azure Key Vault, the causes are a wrong organization tag on the key's current version, an unsupported key type or an AES key shorter than 256 bits, a new role assignment that isn't in effect yet (it can take a few minutes), or vault network rules that block Anthropic.